**Decision guide: where an item goes in a /deposition-prep outline**

The `/deposition-prep` skill belongs to the litigation-legal plugin in Anthropic's claude-for-legal repository. Its outline template has a designated marker or location for each kind of loose item that turns up while an outline is built and reviewed.

**Is it a fact that has not been confirmed against the record?** Flag it inline with `[VERIFY: factual assertion]`.

**Is it a legal point not yet confirmed against current authority?** Rules, deadlines and limits on the scope of questioning all count. The marker is `[UNCERTAIN: legal proposition]`.

**Is the citation itself still pending?** Use `[CITE NEEDED: specific cite]`, which covers both record cites and authority cites.

**Is it the rule that governs this deposition?** It goes in the "Applicable deposition rules" field at the top, which takes FRCP 30, the state rule, the local rule or the standing order with pinpoint cites. That field carries its own marker in the template, `[UNCERTAIN — verify currency]`.

**Is it a prior statement or document to confront the witness with after a contradiction?** Place it in section IV, impeachment material, which is labeled "use if needed."

**Is it a document used as an exhibit?** Add a row to the exhibit list, a table that records the document's Bates number, describes it and ties it to a section of the outline:

```markdown
| # | Bates | Description | Used in section |
|---|---|---|---|
```

**Does it fit nowhere else?** "Notes for the attorney" holds anything the outline does not capture. The template's examples are witness demeanor notes and strategic calls to make in the moment.